**Reaching and authenticating to a remote MCP server**

A developer whose Model Context Protocol (MCP) server runs remotely needs a transport that reaches another machine and can carry credentials. Bearer tokens, API keys and custom headers are among the standard HTTP authentication methods that work for this, and OAuth is the way MCP recommends getting the tokens. Clients send their messages with HTTP POST, while streaming through Server-Sent Events is an option, not a requirement. The MCP transport that works this way is Streamable HTTP.